**The five `allowManaged*Only` locks**

The `allowManaged*Only` locks are five Claude Code managed settings keys:

- `allowManagedPermissionRulesOnly`
- `allowManagedMcpServersOnly`
- `allowManagedHooksOnly`
- `sandbox.network.allowManagedDomainsOnly`
- `sandbox.filesystem.allowManagedReadPathsOnly`

Together they hold parent settings, the settings a launching app passes to Claude Code, as near to restriction-only as the filter allows. An administrator places all five, plus the allowlists they govern, in the same sources that carry the `parentSettingsBehavior: "merge"` opt-in. The locks work independently: turning one on leaves the areas of the other four unrestricted.